**Improving a RAG solution built on AWS or GCP**

Many Anthropic customers build Retrieval Augmented Generation (RAG) solutions on AWS Knowledge Bases or GCP Vertex AI APIs. Such teams can still enrich their document chunks with context for better retrieval, provided that they do some customization, which both platforms require. That was the position given on September 13, 2024 in the Claude Cookbook's guide to this method, which is called Contextual Retrieval. Anthropic and the customer's AWS or GCP account team were named as contacts for guidance.